**Logging in to Claude when left out of the company's SSO application**

Suppose an employee has a Claude Pro account under the company's verified domain, the company turns on single sign-on (SSO) for its Claude organization, and the employee is not among the users added to the SSO application. As long as "Require SSO for Claude" stays off, the employee is not locked out. The same holds for existing Free, Team, Max and Ultra accounts. The way back into the account is the "Continue with email" option.